**Plan in one script, execute in another**

Sofia is automating a refactor. Her single giant command tries to plan the change and apply it in one go, and she would prefer to split the two stages without re-explaining everything to Claude the second time.

Claude Code's headless mode, the non-interactive `-p` command, supports multi-step automation through sessions. The JSON output of a run (`--output-format json`) includes a `session_id`. Sofia's first script produces the plan and saves that output to `/tmp/plan.json`. Her second script reads the ID with `jq` and resumes the session:

```bash
claude --resume "$(jq -r .session_id /tmp/plan.json)"
```

The resumed session carries its full context, so the second pass can carry out what the first pass planned. One script kicks off the work and another picks it up later.